**Pasting an API key into Claude for Manufacturing setup**

A user who drops an API key, a password or a token into the chat while configuring Claude for Manufacturing should expect three things under the plugin's instructions. The credential is turned down, its value is not echoed back, and the user is advised to rotate it. Chat is never a route for supplying credentials. The rule is stated in Step 10, the commercial rates step, of the `onboarding` skill.